**Getting this 400 when creating a Managed Agents session. Does it mean no resources are allowed at all?**

```text
Environment env_... is a self-hosted environment. `resources` are not supported with self-hosted environments.
```

The wording is broader than the rule. Claude Managed Agents (beta) returns this 400 error when a session on a self-hosted environment includes an unsupported resource, and the message mentions `resources` in general without identifying the type that caused it.

You have to find the offender yourself: look through the session's resources for a `file` or `github_repository` entry and remove it. Resources of type `memory_store` are supported on self-hosted sandboxes, so those can stay.